**One of our claude.ai connectors has tools everybody relies on in Claude Code, but I'd rather people didn't load the skills it serves. Can I block just the skills for our organization?**

Yes, there is a per-connector switch. Open the connector in **Organization settings > Connectors** and turn off **Skills from this connector**.

That blocks the MCP skills the connector serves, including typed commands, so members can't get around the block by typing a skill's command themselves. The connector's tools remain available. Normal resource reads from MCP servers are also still allowed when skills are turned off. Use this switch instead of per-tool controls, which don't apply to skills.